**Why one MCP tool keeps prompting, even in `bypassPermissions`**

A Claude Code user can be in `bypassPermissions`, `auto`, or `acceptEdits` mode, have an allow rule matching an MCP tool, and still see a permission prompt each time Claude calls it, with no way to choose "don't ask again". The same tool is denied outright in `dontAsk` mode, and also in a `claude -p` run where nothing can respond to the prompt. This is how Claude Code handles a tool whose Model Context Protocol server has set `_meta["anthropic/requiresUserInteraction"]` to `true` in its `tools/list` entry.